The Fable limit reset is a type of Claude limit reset, an offer given occasionally to eligible plans to restore usage. It gives back the weekly usage spent on Fable models, and weekly usage spent on other models stays where it is. The five-hour limit is handled differently: if the account has one, the Fable limit reset refills it fully, including the usage that went to other models.